**Reading the result of a successful connector approval**

After a Claude Enterprise organization approves a directory connector through the Admin API, the HTTP 200 response shows the outcome. `status` gives the decision, for example `"approved"`, while `resolution_id`, `resolved_at` and `resolved_by` identify it, date it and name who made it. `connector_id` is the organization's Connector, `directory_connector` is the listing members asked for, `created_at` and `latest_requested_at` date their requests, and `blocked` reports a Connector Request Block. With `type` set to `"connector_request"`, this is the Connector Request object from Approve Connector Request, a beta endpoint closed to Claude Console and HIPAA-readiness organizations.